**Q: I assume `createLineChart` in the build-dashboard skill shades the area under every line by default, since it sets a background color. Correct?**

It doesn't. In the build-dashboard skill of Anthropic's data plugin (knowledge-work-plugins repository), `createLineChart(canvasId, labels, datasets)` builds a Chart.js `type: 'line'` chart with multiple datasets, and each one uses `fill: ds.fill || false`, so filling is off unless the dataset asks for it. Colors cycle through the `COLORS` list: the border takes `COLORS[i % COLORS.length]`, and the background takes the same color plus `'20'`.

```javascript
datasets: datasets.map((ds, i) => ({
    label: ds.label,
    data: ds.data,
    borderColor: COLORS[i % COLORS.length],
    backgroundColor: COLORS[i % COLORS.length] + '20',
    borderWidth: 2,
    fill: ds.fill || false,
    tension: 0.3,
    pointRadius: 3,
    pointHoverRadius: 6,
}))
```

The remaining per-dataset settings are `borderWidth: 2`, `tension: 0.3`, `pointRadius: 3` and `pointHoverRadius: 6`.